Amara, a biology graduate student who writes analysis scripts, wants to try add-ons for Claude Code in her lab's project and needs the order of steps. The plugins README in the anthropics/claude-code repository lists three. First, install Claude Code globally:

```bash
npm install -g @anthropic-ai/claude-code
```

Second, move into the project folder and start the tool:

```bash
claude
```

Third, install plugins from a marketplace with `/plugin`, or configure them in the project's `.claude/settings.json`.

Step one carries a caution. The repository's main README marks npm installation as deprecated and recommends other methods, such as this one for macOS and Linux:

```bash
curl -fsSL https://claude.ai/install.sh | bash
```

Amara can install with the recommended command and then follow the remaining two steps as written.